The team behind a real estate listing parser edits its output definition often. Some deploys make the next request slow, while others change nothing in the timing. The parser uses Claude Opus 5.5.

The pattern comes from the grammar cache in structured outputs on Claude Platform. For Claude Mythos Preview and models numbered 5.5 or lower, each JSON schema is compiled into a grammar that is cached. A change to the schema's structure invalidates that cache. An edit limited to `description` fields leaves it valid.

```json
{
  "type": "object",
  "properties": {
    "bedrooms": { "type": "integer", "description": "Number of bedrooms" }
  },
  "required": ["bedrooms"],
  "additionalProperties": false
}
```

Rewording "Number of bedrooms" keeps the cached grammar. Adding a `bathrooms` property changes the structure, so the next request waits for compilation. The team can tune descriptions freely and group structural edits into fewer deploys.